**Controlling who signs in to the Claude apps gateway**

Developers sign in to the Claude apps gateway through the organization's identity provider (IdP), and the protocol between the two is OpenID Connect, abbreviated OIDC. To link them, an administrator supplies the issuer, the client and the claim mapping, and states who is allowed to sign in. All of these settings belong in the block of `gateway.yaml` named after the protocol, `oidc`, which no configuration file may omit.